In a birdwatching journal app, Claude's streamed reply is appended to one long buffer. When a reply has several parts, such as a sentence followed by a tool call, the pieces run together, and the developer has been guessing at the boundaries.

The Claude Messages API marks them already. Each part of a streamed reply is a content block, sent as `content_block_start`, one or more `content_block_delta` events, and `content_block_stop`. All three event types carry the block's `index`, so the app can keep one buffer per index. A text block begins empty and is filled by `text_delta` deltas, each with a piece of text in `text`:

```sse
event: content_block_start
data: {"type": "content_block_start", "index": 0, "content_block": {"type": "text", "text": ""}}

event: content_block_delta
data: {"type": "content_block_delta", "index": 0, "delta": {"type": "text_delta", "text": "Hello"}}

event: content_block_stop
data: {"type": "content_block_stop", "index": 0}
```